**When nothing you selected in Claude Code's `/plugin` menu installs**

If you pick plugins in Claude Code's `/plugin` menu and every one of them fails, the menu closes and leaves a summary of what failed. Read the text in parentheses after the plugin name, because resolving the problem it describes is the fix. The summary takes one of two forms: `Couldn't install: <plugin> (<reason>)` or `Failed to install: <plugin> (<reason>)`.